**Adding tests to every module of a large codebase**

A maintainer wants Claude to write unit tests for each of several hundred modules, the same procedure every time. One way is to build the job on the Messages API. There is a second route, and it suits a team that can upload the files or mount the GitHub repository holding them and that is comfortable depending on a beta product. Those two conditions are the trade-offs of that route, which is Claude Managed Agents.